Running a local search scan and reading scan reports are separate jobs, and one Claude marketplace plugin gives Claude a separate tool for each step. To start a scan there is `runLocalFalconScan`. To see which scan reports exist there is `listLocalFalconScanReports`, and to fetch a report there is `getLocalFalconReport`, whose name omits the word "Scan". These three tools belong to Local Falcon.